"When code is a commodity, what actually matters in product development" is a session from Code with Claude London. Its description says that it covers three real builds. The first is a SaaS (software as a service) product built in 10 days. The second is a multi-city community built on MCP integrations, and the third is an enterprise advisory pipeline.